**Reference: the IDs and URLs that matter in canva-creator**

Anthropic's canva-creator skill, in the small-business plugin, passes several identifiers and links between Canva, the preview shown to the owner, and HubSpot. Each has a defined role.

**`asset.id`** identifies an uploaded photo. Claude obtains it by calling `POST /v1/asset-uploads` and polling `GET /v1/asset-uploads/{job_id}` until `status == "success"`. The skill describes it as the sole value that works in an autofill image field. Substituting a URL, a file path, an empty string or a stale ID gives no warning, and Canva's stock landscape graphic appears instead of the photo.

**`design.canva.ai` thumbnails** come back in autofill responses. The skill says they expire within minutes and leave broken "Show Image" placeholders when embedded as markdown images. They are not used downstream and are never re-embedded.

**Permanent export URLs** come from `export-download.canva.com` or from the `export-design` MCP tool, and they do not expire. The REST route is `POST /v1/exports` with `format.type: "png"`, followed by polling `GET /v1/exports/{job_id}` and capturing `urls[0]`. The MCP route passes the design ID to `export-design`. Of the preview URL types, this is the only one safe to embed, and it is also what gets attached to the HubSpot post later.

**The Canva edit URL**, `https://www.canva.com/d/{design_id}`, links to the design itself.

These pieces set the order in which candidates are shown. The native Cowork carousel comes first, because it renders the autofill result directly through the connector's authenticated session. Embedded export PNGs replace it if it fails to render or one position is broken. The edit link is the final fallback.